Workers in clinical-note-extract, a skill of Anthropic's experimental Claude for Healthcare plugin, return only what they read in the note: `value`, `span`, the three assertion axes (`presence`, `temporality`, `experiencer`), `unit` and `null_reason`. They do not validate anything themselves. The validation pass in the calling session runs each field's `check`, such as a terminology lookup or a range, date or pattern test, and attaches the results.